A criminal defense clinic director wants his students to build every part of a case write-up unaided, with the AI acting only as a coach. He also wants to see who is improving.

The `teach` value of `pedagogy_posture`, set in his supervisor guide, matches this goal. In that posture, the `memo` skill of Anthropic's legal-clinic plugin (anthropics/claude-for-legal) tells Claude not to produce the framework or the scaffold content. Claude asks the student to frame the issues, state the rules from their research and do the application. It gives feedback and asks leading questions when the student is stuck.

A model rule statement or model application paragraph appears only after two attempts, and only for the section the student is stuck on. The skill also has Claude track what the student got right and wrong so the supervisor can see progress.